# Who does what: Owner and operator during an MCP tunnel CA change

Replacing the certificate authority (CA) of an MCP tunnel in Claude Enterprise mixes two kinds of work. An Owner (the Owner or Primary Owner role) works on the tunnel's page, opened from **Organization settings > Tunnels** in claude.ai. The operator works in a terminal with access to each install.

The table follows "Replace the CA of your server certificate", the procedure for installs where you supplied a server certificate. Finish preparing for the replacement before row 1.

| Order | Person | Action |
| --- | --- | --- |
| 1 | Operator | Records the old CA's fingerprint |
| 2 | Operator | Creates the new CA |
| 3 | Operator with an Owner | Adds the new CA to the tunnel |
| 4 | Operator | Deploys a certificate from the new CA on every install |
| 5 | Operator | Stops serving the old certificate |
| 6 | Operator | Tests the tunnel with a tool call |
| 7 | Owner | Revokes the old CA under **Certificates** |

Schedule the Owner for two moments. The first comes before deployment: the tunnel gets the new CA before any certificate issued from it goes out. The second comes only after the tool-call test has passed. Give the Owner the fingerprint from row 1, since that value singles out the entry to revoke.

Row 7 can't be done early. From the instant of revocation, an install still using that CA fails its requests, and recovery needs an Owner to add the CA back or needs you to replace it.

The "Replace your own CA" procedure, for a supplied CA and key, revokes the same way: an Owner, the **Certificates** list, the old fingerprint, and a passed test.